Scientific-problem-selection, a skill in Anthropic's bio-research plugin that helps scientists decide which research problems to pursue, sorts its expected outcomes into three horizons. The first is immediate, meaning after the workflow is completed. The second is 6-month and the third is 2-year. Among all the outcomes it lists, the skill singles out "time well-spent", which sits in the 2-year group, as the ultimate measure.